**Q: My log shows a bare number when a Zoom video canvas subscription fails on Windows. What names do the numbers map to?**

The number is the `reason` argument of the `onVideoCanvasSubscribeFail` delegate callback, of type `ZoomVideoSDKSubscribeFailReason`. The Windows video rendering example in the Zoom plugin's Video SDK skill (anthropics/knowledge-work-plugins) lists seven codes, running from 0 to 6:

| Code | Reason |
|---|---|
| 0 | None |
| 1 | HasSubscribe1080POr720P |
| 2 | HasSubscribeTwo720P |
| 3 | HasSubscribeExceededLimit |
| 4 | HasSubscribeTwoShare |
| 5 | HasSubscribeVideo1080POr720PAndOneShare |
| 6 | TooFrequentCall |

Codes 1 through 5 concern subscriptions that already exist or limits that have been reached. Code 6 concerns calling too frequently, and the example's fix for it is `Sleep(200)` between calls.